Two native SDK packages and three web repositories served as the test material when Zoom Contact Center lifecycles and architecture were checked for Claude's Zoom plugin. On the native side these were `android-zccsdk-5.2.0.zip` and `ios-zccsdk-5.2.0.zip`; on the web side, the GitHub samples zoom/zcc-nextjs-sample, zoom/zcc-javascript-quickstart and zoom/ZCC-Zoom-App-Advanced-Sample. The outcome is written up as the Samples Validation Summary, a reference in the contact-center skill of the partner-built Zoom plugin in anthropics/knowledge-work-plugins.